**Role values by organization type in `anthropic_organization_users`: a comparison**

Roles show up twice in the `anthropic_organization_users` data source of the Anthropic Terraform provider (public beta). The `roles` argument is an optional filter on the users to return, and the `role` attribute on each returned item states that user's organization role. The values that the filter accepts vary with the organization type.

| Organization type | Values accepted by `roles` |
|---|---|
| Console and API | `user`, `developer`, `billing`, `admin`, `claude_code_user` |
| Claude Enterprise | `user`, `owner`, `primary_owner`, `membership_admin`, `managed` |

Each type accepts five values, and `user` is the only one that they share. `admin` belongs to the Console and API list, while the similarly named `membership_admin` belongs to the Claude Enterprise list.

For the returned `role` attribute, the schema gives one combined list of nine available values: "admin", "billing", "claude_code_user", "developer", "managed", "membership_admin", "owner", "primary_owner" and "user". These nine are the two rows of the table merged, with `user` counted once.

The filter's matching rule is described once for both types. It keeps the items whose `role` equals any one of the supplied values, which are OR'ed together, and an empty list matches nothing. The blocks below apply that rule in each setting:

```hcl
# Console or API organization
data "anthropic_organization_users" "builders" {
  roles = ["developer", "claude_code_user"]
}

# Claude Enterprise organization
data "anthropic_organization_users" "owners" {
  roles = ["owner", "primary_owner"]
}
```

The first matches users whose role is `developer` or `claude_code_user`. The second matches users whose role is `owner` or `primary_owner`.